**What is Resumable Messages, and is it something I have to adopt?**

*I just started on Claude Platform and keep seeing the name.*

It's a beta feature for resuming a turn, and using it is your decision. A request enables it, and the beta header is `resumption-2026-10-08`. When a turn is unfinished, the response can end with a resumption token, which a later request sends to continue that turn.

Supported models include `claude-opus-5-6`, `claude-sonnet-5-6`, `claude-haiku-5-5` and `claude-opus-4-8`. It's in beta on the Claude API, Claude Platform on AWS, Google Cloud, Microsoft Foundry and Amazon Bedrock. On Bedrock it isn't available in AWS GovCloud, and `bedrock-runtime` offers it through InvokeModel only, not Converse.

One gap matters: the token arrives only when a response ends, so a turn's first request can't be resumed if its connection drops.